# Code review briefing: Zoom Team Chat webhook routes

A webhook route is the server endpoint that receives Zoom's POST requests when users install a Team Chat chatbot, message it or click its buttons. The Team Chat webhook guide in the partner-built Zoom plugin for Claude lists five best practices for such routes, and each one becomes a review question below.

1. **Is the signature always verified?** The route should call `verifyZoomWebhookSignature(req)`, the guide's function that checks the `x-zm-signature` header against an HMAC-SHA256 signature, before it handles any event. Skipping the call leaves the endpoint open to fake webhooks.

2. **Does the route respond quickly?** The guide states that Zoom expects a 200 response within 3 seconds. After verification, the route should send `res.status(200).json({ success: true })` immediately and process the event asynchronously. A route that awaits a slow LLM call before responding may time out.

3. **Are all events handled gracefully?** The `switch` on the event name needs a `default` case. The guide warns that a handler without one crashes on new events.

   ```javascript
   default:
     console.log('Unsupported event:', event);
     return res.status(200).json({ success: true });
   ```

4. **Is webhook activity logged?** Each log entry should carry the event name, an ISO timestamp from `new Date().toISOString()`, `payload.accountId` and `payload.userId`.

5. **Do secrets come from environment variables?** The guide contrasts two ways of setting the token:

   ```javascript
   // ✅ GOOD
   const SECRET_TOKEN = process.env.ZOOM_VERIFICATION_TOKEN;

   // ❌ BAD - Hardcoded secret
   const SECRET_TOKEN = 'abc123xyz';
   ```